**Running a repository-aware agent on AWS or Google Cloud**

A developer whose project is on AWS can have an agent clone a GitHub repository and push changes through Claude Platform on AWS. On Google Cloud, the corresponding offering is Claude Models on Google Cloud (Anthropic managed). The Claude API supports the same work directly. In all three places the capability is in beta, and it goes by the name GitHub access, part of Claude Managed Agents.